**The orchestrator-workers pattern**

Some tasks benefit from several perspectives, yet nobody can say beforehand which perspectives will be worth having. Two traditional remedies exist, and both have a cost. A person can prompt the model by hand several times, or a developer can hardcode parallelization, in which a fixed set of prompts runs for every request and yields the same variations whatever the context.

The orchestrator-workers pattern, presented in a Claude Cookbook recipe published on December 19, 2024, takes a third route. A central language model (LLM), called the orchestrator, studies each task as it arrives and works out which subtasks would be most valuable for that case. It hands those subtasks to specialized worker LLMs, and the workers' combined results are synthesized.

Work proceeds in two phases.

1. **Analysis and planning.** The orchestrator is given the task and its context. It considers which approaches would be valuable and writes structured descriptions of the subtasks in XML.
2. **Execution.** Worker LLMs carry out the subtasks that the orchestrator described.

What separates this from simple parallelization is flexibility. In a pre-defined parallel workflow, the developer writes the list of subtasks before any input is seen. In orchestrator-workers, that list does not exist until runtime, when the orchestrator derives it from the specific input. Two different requests can therefore be broken down in two different ways, and this is why the pattern is more adaptive than a parallel workflow whose branches are fixed in code.